The portfolio skill (`/ip-legal:portfolio`) in the ip-legal plugin of Anthropic's claude-for-legal repository receives new asset records from three places: prosecution skills, when an application is filed or a mark clears; clearance skills, when a mark is adopted and a filing is queued; and assignment recordals. It sends "file §8 now" triggers to the attorney, stating the deadline for the §8 trademark declaration and what to bring. The skill files nothing itself, and every action it surfaces is for the attorney or foreign associate to execute.